**Do self-paced /loop runs work in Claude Code on Amazon Bedrock and other providers?**

*We run Claude Code through Amazon Bedrock. A colleague says a bare `/loop` and Claude-chosen intervals aren't available to us. True?*

Your colleague is mistaken, provided your version is recent enough. Dynamically chosen intervals, where Claude picks the delay between iterations, work on every provider. So does the built-in maintenance prompt, which `/loop` uses when you give no prompt of your own. Both also work with feature-flag fetching turned off.

Both require Claude Code v2.1.248 or later in these cases:

- Amazon Bedrock
- Claude Platform on AWS
- Google Cloud's Agent Platform
- Microsoft Foundry
- feature-flag fetching turned off

On Bedrock, confirm that you are running v2.1.248 or later.